**Registering `run-tests-async.sh`**

`.claude/hooks/run-tests-async.sh` is a project script that runs tests in the background after Claude Code writes or edits a file. Save it at that path, make it executable with `chmod +x`, and add this `PostToolUse` hook to `.claude/settings.json` in the project root. The `async` flag lets Claude keep working while tests run.

```json
{
  "hooks": {
    "PostToolUse": [
      {
        "matcher": "Write|Edit",
        "hooks": [
          {
            "type": "command",
            "command": "${CLAUDE_PROJECT_DIR}/.claude/hooks/run-tests-async.sh",
            "args": [],
            "async": true
          }
        ]
      }
    ]
  }
}
```